# Troubleshooting: you cannot tell why an MCP transport decision was made

**Symptom.** You are implementing a Model Context Protocol (MCP) transport and want the reasoning behind a behavior, or the status of a proposal that would change it.

**What to expect.** The record is meant to be findable. The MCP Transports Working Group (WG) lists among its success criteria that its decisions, proposal status and supporting rationale stay publicly discoverable, either in the working group repository or through links from it. That repository is `modelcontextprotocol/transports-wg` on GitHub.

**Check 1: the `proposals` directory.** Decision records are kept here together with the proposals themselves, which makes it the natural first stop.

**Check 2: the `meetings` directory.** The group's meeting notes are stored in this directory of the same repository.

**Check 3: outbound links.** The criterion allows material to be linked from the repository and not only stored in it, so follow links from the pages you find before concluding that no rationale exists.

**Check 4: the Discord channel.** Asynchronous discussion of WG topics happens in `#transports-wg` on the MCP Discord, at discord.gg/modelcontextprotocol. Raise the question there if the repository has not answered it.

**If the decision was a prioritization or an SEP closure.** An SEP is a proposal presented to Core Maintainers through the SEP process. WG Leads decide proposal prioritization autonomously, and they triage and close in-scope SEPs autonomously with documented rationale. The charter's changelog entry of 2026-11-06 recorded that the WG roster listed Shaun Smith and Kurtis Van Gent as WG Leads.